A C# service that tags podcast transcripts reaches Claude through AWS. To switch keys for a second customer, it copies the existing client with a different key, yet the copy keeps authenticating the old way.

Anthropic's C# cloud platform clients determine how to authenticate when they are built, and most use the `Authorization` header for it. This covers the Bedrock, Bedrock Mantle, Foundry, Google Cloud and AWS clients, plus `AnthropicVertexClient`. The releases of these packages that depend on the Anthropic C# SDK v13, the major version for API version `2026-10-21`, ignore an `ApiKey` or `AuthToken` set through `WithOptions`. The copy retains the credentials that the original was built with.

For `AnthropicAwsClient`, using another key means building a new client and setting `ApiKey` in its `AwsClientOptions`. The transcript service would construct one client for each key it needs.